**Troubleshooting a Claude API request in the `ant` CLI**

When an `ant` command misbehaves, seeing the complete HTTP exchange helps, and adding `--debug` writes both request and response to stderr.

```bash
ant models list --debug
```

Error responses have their own output controls. To choose the format of an error, use `--format-error`, and to filter or reshape it with a GJSON path, use `--transform-error`; they mirror `--format` and `--transform`. If requests need to go to a base URL other than the default, the override is `--base-url`.